**How many sends for an already-allowed call?**

*Claude Managed Agents, TypeScript, custom tool. Permission says allow. One round trip or two?*

One. An `agent.custom_tool_use` event with `evaluated_permission: "allow"` needs no approval prompt and no `user.tool_confirmation`. Execute the tool, then return its output in a single `user.custom_tool_result` event. In this snippet, `callTool` is your own function for running the tool:

```typescript
case "allow": {
  await client.beta.sessions.events.send(session.id, {
    events: [{
      type: "user.custom_tool_result",
      custom_tool_use_id: event.id,
      content: [{ type: "text", text: await callTool(event.name, event.input) }]
    }]
  });
  break;
}
```

The two-step exchange belongs to calls marked `"ask"`, where the client sends a confirmation first and sends a result only if the call was approved. A denied call gets no reply from the client, because the server answers it.